**Q: For an action my sandbox can't perform, which is better: hide it from Claude up front, or fail when it's called?**

Hide it. All 17 members of `computer_toolset_20260801` start out enabled, and that includes `zoom`. If your environment can't produce zoom images, withhold that member through `configs`, the per-member settings on the toolset entry. That is preferred over leaving it on and returning errors.

```json
{
  "type": "computer_toolset_20260801",
  "configs": { "zoom": { "enabled": false } }
}
```

Keep the failure path as a fallback. If Claude calls a member that you withheld or never implemented, reply to that block with a `tool_result` that has `is_error: true`.